**I've been using Claude Cowork for a while and heard that Claude also works in Chrome and in M365. Should I set up both right away?**

You don't need both to get started. Claude in Chrome and Claude in M365 are additional surfaces, meaning other places where you can work with Claude, and each is something that you install.

The Claude Academy course "Introduction to Claude Cowork" advises choosing the surface that lines up with where most of your real work happens. If that's Chrome, pick Claude in Chrome, and if it's M365, pick Claude in M365. Install the one you chose and use it on a single task.